The 42Crunch API Security Testing plugin for Claude Code does three things, according to its Claude marketplace listing. First, it automatically audits OpenAPI specs. Second, it detects vulnerabilities aligned with the OWASP API Security risks, and the listing names two of those risks by their abbreviations, BOLA and BFLA, as included examples. Third, it applies AI-powered fixes. The plugin therefore covers both finding API security problems and repairing them, as the listing presents it.